**Restricted changes: a term from the Claude Tag API**

"Organizations with restricted changes" is a category in the Claude Tag API, a beta available to Claude Enterprise organizations only. The category includes organizations that store data outside the US. It matters for Claude Tag Bundles, which give Claude tools in the Slack channels and workspaces they're attached to and can load plugins into Claude's sessions. Some organizations can't add plugins to a Bundle, and those with restricted changes might also be unable to add back any plugin that was removed.